After a product launch, design lead Hana wants to recognize a colleague who stayed late to fix the mockups. She also wants to ask others how her newest hire, Sarah, is doing, and to read what people have already said about her.

The feedback features of the Windmill HR connector for Claude handle all three requests inside the Windmill performance review platform. Its marketplace listing says users can give feedback and shoutouts, request feedback about anyone on their team, and query everything that has been shared. Hana can ask Claude to post the shoutout, then ask it to request feedback about Sarah. For the existing comments, the listing offers a ready prompt: "Summarize the feedback Sarah received this quarter."